# Code review: asking Claude about a PDF through the Claude API

A pull request adds this Python code to ask Claude about `model-card.pdf`:

```python
content = [
    {"type": "text", "text": "What are the key findings in this document?"},
    {
        "type": "image",
        "source": {"type": "base64", "data": pdf_data},
    },
]
```

**Comment 1: wrong block type.** The `type` field tells the API what a content block contains. `"image"` is for JPEG, PNG, GIF and WebP files, and `"text"` is for text. A PDF belongs in a document block, which has `type` set to `"document"`.

**Comment 2: missing media type.** A PDF sent as base64 (the file encoded as text inside the request) also needs `media_type` set to `application/pdf`. The document block's `source` could instead point to a public URL or to a file ID from the Files API.

**Comment 3: swap the blocks.** Claude's answers tend to be better when the file precedes the question, so the document block should lead the list.

**Comment 4: drop the planned chart-extraction step.** The description proposes pulling charts out of the PDF and sending them separately. That work isn't needed. For every page, the API gives Claude an image of the page together with the page's text as a string, so charts and diagrams are already available to ask about.

The revised code:

```python
import base64

with open("model-card.pdf", "rb") as f:
    pdf_data = base64.standard_b64encode(f.read()).decode("utf-8")

content = [
    {
        "type": "document",
        "source": {
            "type": "base64",
            "media_type": "application/pdf",
            "data": pdf_data,
        },
    },
    {"type": "text", "text": "What are the key findings in this document?"},
]
```